Investigators' financial interests travel to the FDA along with a product's marketing application, sent by the sponsor, which also keeps the records. They reach the sponsor through a financial disclosure form that investigators complete every year and at the end of the study, and the duty to disclose extends to sub-investigators too. Anthropic's clinical-trial-protocol skill, in the life-sciences repository, writes this process into its Conflict of Interest Policy and ties it to 21 CFR Part 54 (Financial Disclosure by Clinical Investigators).